Hookify, a plugin in Anthropic's claude-plugins-official repository, keeps each rule in a `.local.md` file, and most rule management happens on that file. Editing it modifies the rule, its frontmatter `enabled` field switches the rule off or on, and removing it deletes the rule. New rules come from the `/hookify` command. The footer of `/hookify:list` spells this out:

```
To modify a rule: Edit the .local.md file directly
To disable a rule: Set `enabled: false` in frontmatter
To enable a rule: Set `enabled: true` in frontmatter
To delete a rule: Remove the .local.md file
To create a rule: Use `/hookify` command
```